Account research done for Anthropic's business development team gets checked against two things the team curated itself: outbound guidance and criteria for its ideal customer profile (ICP). To carry out that deep research, Claude is connected to the data warehouse, Gong, Salesforce, and sales tools such as Apollo and Common Room. This is how John Albert's August 7, 2026 article describes the workings of the prospecting skill that runs overnight across a rep's book of accounts.